The seating plan for a 600-guest banquet finishes computing just as a catering assistant has another answer due: a script that Claude wrote is waiting on `count_allergens`. The developer assumes the two need separate requests.

One message is enough. The seating job was an async call on the Claude Messages API, first answered with `status: "running"`, so its outcome is a late result. A late result can travel with the final result for a call that Claude's code made through programmatic tool calling:

```json
{
  "role": "user",
  "content": [
    { "type": "tool_result", "tool_use_id": "toolu_02", "content": "Nut allergies: 11 guests" },
    { "type": "tool_result", "tool_use_id": "toolu_01", "content": "Seating plan ready: 60 tables" }
  ]
}
```

Late results can likewise join the answers to the `tool_use` blocks of a `stop_reason: "tool_use"` response that has a pending server tool or MCP connector call. In both cases the message holds only `tool_result` blocks.